Two colleagues at a ski-resort booking company disagree. Both want trace data about their Claude requests sent to the company's monitoring tool. One prefers to set it up by hand today, and the other insists that configuration should live in scripts.

Claude Platform accommodates either preference. The feature is OpenTelemetry API tracing, and the place that traces are delivered to is called a telemetry destination. A destination can be added in two ways: in the Console, which suits the colleague who wants to do it by hand, or through the Admin API, which suits the one who wants it scripted.

Workspace selection is part of the API tracing setup, so the pair should also agree on which of their workspaces to choose. Both routes are described at `https://platform.claude.com/docs/en/manage-claude/opentelemetry/api.md`.